**`content_size_bytes` and `content_sha256` (memories on Amazon Bedrock, beta)**

`content_size_bytes` and `content_sha256` are fields of the `BetaManagedAgentsMemory` object, which the Claude API's beta Create a Memory endpoint on Amazon Bedrock returns and which stands for a text document at a path inside a memory store. Both fields are always set. That includes responses that use the query setting `view=basic`, where `content` is `null`. Because of this, you can detect changes to a memory without fetching its content.